**Activating the command channel so that its status event arrives**

Joining a Zoom Video SDK session on Web is not enough to be sure the command channel, used for custom data exchange among participants, is running. An app that waits for a connection notification and never gets one has, according to the Zoom plugin's guide in Anthropic's knowledge-work-plugins repository, left out the activation call. That call has to be made explicitly once the join has completed:

```javascript
await client.join(topic, jwt, userName);
const cmdClient = client.getCommandClient();
```

The notification that stays silent without `client.getCommandClient()` is the `command-channel-status` event.